**Q: I generate frames in my own pipeline and want them to be my bot's video in a Zoom Video SDK session on Linux. Which interface handles that, and when do I register it?**

Use `IZoomVideoSDKVideoSource`, the interface for injecting video. In the Zoom plugin's Video SDK Linux guide, the class implements `onInitialize`, which supplies the sender, plus `onStartSend()`, `onStopSend()` and `onPropertyChange(...)`. Frames go out through `sendVideoFrame`. Register it before joining by assigning it to `session_context.externalVideoSource`.

```cpp
class MyVideoSource : public IZoomVideoSDKVideoSource {
public:
    virtual void onInitialize(IZoomVideoSDKVideoSender* sender,
                             IVideoSDKVector<VideoSourceCapability>* caps,
                             VideoSourceCapability& suggest) override {
        video_sender_ = sender;
    }
    virtual void onStartSend() override {
        // Start sending video frames
    }
    virtual void onStopSend() override {}
    virtual void onPropertyChange(...) override {}

    void SendFrame(char* y, char* u, char* v, int w, int h, int rotation) {
        if (video_sender_) {
            video_sender_->sendVideoFrame(y, u, v, w, h, 0, rotation);
        }
    }

private:
    IZoomVideoSDKVideoSender* video_sender_ = nullptr;
};

// Set before joining
session_context.externalVideoSource = new MyVideoSource();
```